**Support thread: "Can one run use Sonnet without touching my agent?"**

**Developer:** My agent in Claude Managed Agents (beta) has `{"id": "claude-opus-5-6", "effort": "high"}` as its `model`. I want a single session on a Sonnet model. Do I edit the agent and then edit it back?

**Support:** No edit is needed. A session can override `model`, `system`, `tools`, `mcp_servers` or `skills`, and the stored agent stays as it is. The supported Sonnet IDs are `claude-sonnet-5-6`, `claude-sonnet-5-5`, `claude-sonnet-5` and `claude-sonnet-4-6`.

**Developer:** Will that session keep high effort?

**Support:** Only if the override asks for it. An overriding `model` replaces the agent's whole `model` object, so the agent's `effort` is not inherited. Write the level into the override's object:

```json
{"id": "claude-sonnet-5-6", "effort": "high"}
```

**Developer:** So `effort` always lives inside `model`?

**Support:** In an agent definition, yes, and so do `speed` and `inference_geo`. All three sit beside `id`, as in `{"id": "claude-opus-5-6", "speed": "standard", "effort": "high", "inference_geo": "global"}`. A bare string such as `"claude-opus-5-6"` is valid too. When you create an agent, the response fills in defaults for `model` fields you left out. In the documented example with `model="claude-opus-5-6"`, it returned `"speed": "standard"` and `"effort": {"type": "medium"}`, an object with a `type` key.

**Developer:** What else could I try?

**Support:** The other supported families are these:

- Opus: `claude-opus-5-6`, `claude-opus-5-5`, `claude-opus-5`, `claude-opus-4-8`, `claude-opus-4-7`, `claude-opus-4-6`, `claude-opus-4-5-20251101`
- Haiku: `claude-haiku-5-5`, `claude-haiku-4-5-20251001`
- Fable: `claude-fable-5-2`, `claude-fable-5-1`, `claude-fable-5`
- Mythos: `claude-mythos-5-2`, `claude-mythos-5-1`, `claude-mythos-5`, `claude-mythos-preview`